`anthropic-beta: max-tokens-3-5-sonnet-2024-07-15` was a Claude API header with a short working life. Anthropic introduced it on July 15, 2024, and sending it let Claude Sonnet 3.5 generate outputs up to 8,192 tokens long:

```
anthropic-beta: max-tokens-3-5-sonnet-2024-07-15
```

The 8,192-token output length came out of beta on August 19, 2024, after which Claude Sonnet 3.5 requests did not have to include this header.